Someone using a partner's agent should see the partner's brand and should not take the agent for Claude Code, Claude Cowork or another Anthropic product. A partner can still credit Claude through an allowed form such as "{YourAgentName} Powered by Claude". This requirement to keep a distinct identity comes from the branding guidelines for Claude Managed Agents, a beta feature of Claude Platform.